`microsoftAuthDefaultAccount` came to third-party deployments in Claude Desktop v2.26454.0 (2026-10-06) with a default of `disabled`. When it was set to `enabled`, Connect on the Microsoft 365 connector on Windows signed in with the work account already signed in to Windows, and no account picker appeared. The same release gave the Microsoft 365 connector a "Use a different account" button and a line showing the signed-in account.